A short experiment tells a team whether warming the Claude API prompt cache pays off for its extended-thinking calls (`thinking.type: "enabled"`, limited to Claude Mythos Preview and to Claude 4.6 and earlier models). First send the `max_tokens: 0` warm-up without that setting, since the combination is rejected. Then send one real request while the entry is within its time to live, 5 minutes by default. The answer lies in that first real request's `cache_read_input_tokens`.